**Q: So I was working inside one of my Claude Code projects last week, made a scheduled task from there, and now I honestly can't remember where to find it. Does the project list it somewhere?**

Yes. Open that project's **Scheduled tasks** view. In Claude Code, scheduled tasks created from a project appear there. A project is ongoing work that Claude coordinates across parallel cloud sessions, and a cloud scheduled task (formerly a routine) is a saved prompt, set of repositories, and set of connectors that runs automatically in the cloud. The general place to create and manage scheduled tasks is claude.ai/code/routines. Cloud scheduled tasks in Claude Code are in research preview on Pro, Max, Ultra, Team, and Enterprise plans, so their behavior may change.